The build-dashboard skill in Anthropic's Data Analyst plugin defines three status colors as CSS variables: `--positive`, `--negative` and `--neutral`. Two of them appear on KPI cards, the boxes at the top of a dashboard that show headline numbers. A card's change figure has the class `.kpi-change`, and adding `positive` or `negative` to it applies the matching color.

```css
:root {
    /* Status colors */
    --positive: #28a745;
    --negative: #dc3545;
    --neutral: #6c757d;
}

.kpi-change.positive { color: var(--positive); }
.kpi-change.negative { color: var(--negative); }
```